**Q: Why might tool results from my self-hosted worker stop getting through? The worker process lives in a `limited` cloud sandbox.**

A self-hosted worker in Claude Managed Agents (beta) delivers its tool results as session events, and sending session events is one of the Claude API calls restricted from a `limited` cloud sandbox. The worker's credential gets no exemption. Its calls fail like any other session-event call from that sandbox: 400 with a credential from the session's organization, and 400 or 403 with one from another organization.

The error reaches sandboxes in stages from December 14, 2026, which means a worker can operate normally until the rollout arrives. Move those calls out of the `limited` sandbox even if results are still being delivered.